**Diffing Bundle repos in a test: is the response order predictable?**

*I'm writing snapshot tests against Get Bundle Repositories in the Claude Tag API. Should I sort the results myself, and do I need to dedupe repos that show up under both access levels?*

The order is defined. Each list comes back sorted by Unicode code point, with letter case ignored. One call returns the Bundle's write access list (`repositories`) and its read-only list (`read_only_repositories`) together, and neither is paginated, so there is no cursor to follow.

Deduping across the two lists isn't needed either. When a repository has write access, it is listed under `repositories` alone and does not also appear under `read_only_repositories`.

The Claude Tag API is in beta and is open only to Claude Enterprise organizations.